**Replacing a tool with a new `tool_definition`**

A `tool_definition` sent under a name already in use, with different contents, replaces the earlier definition from its position in the conversation onward. In the Claude Messages API this is how you change a tool's schema or move a server tool to a newer version. It requires the `inline-tools-2026-09-15` beta header and a model with mid-conversation system messages. If `db_query` originally took only `sql`, this block in a `role: "system"` message gives it a second property:

```json
{
  "type": "tool_addition",
  "tool": {
    "type": "tool_definition",
    "definition": {
      "name": "db_query",
      "description": "Run a read-only SQL query against the analytics database.",
      "input_schema": {
        "type": "object",
        "properties": {
          "sql": { "type": "string" },
          "database": { "type": "string" }
        },
        "required": ["sql"]
      }
    }
  }
}
```